**Plugin dependencies in a Claude Code marketplace**

Plugin dependencies let one entry in a Claude Code marketplace declare that it relies on other plugins. A marketplace is a catalog of plugins defined in a `marketplace.json` file, and each plugin in it has an entry. The plugins that an entry depends on can come from the same catalog or from a different marketplace. A dependency can carry a version range, and Claude Code resolves that range against git tags named in this form:

```
<plugin>--v<version>
```